Confirming that automated help answers follow IT policy takes a direct comparison: pick some replies, open the article each one links to, and see whether the reply agrees with it. Any mismatch gets a correction posted in the same thread. The help channel's owner should do this review for the first weeks after Claude Tag, which adds @Claude to the channel, starts answering requests from the IT knowledge base.